**One answer out of a multi-step tool conversation**

A request such as "check the weather in Paris and add 15 and 27" can produce several Claude messages before the reply that matters. When an application only displays that closing reply, iterating over the beta SDK tool runner is unnecessary. The language decides the call: PHP uses `$runner->runUntilDone()`, Go uses `runner.RunToCompletion(ctx)`, C# uses `runner.RunUntilDoneAsync()`, Python uses `runner.until_done()`, and TypeScript code simply writes `await runner`. Java and Ruby work differently: Java has no such shortcut, and Ruby's `run_until_finished` returns all messages.